# Post-Incident Review: The Setup Check That Proved Nothing

**Background.** Our team calls Claude through Claude Platform on AWS. Anthropic operates the service, while AWS supplies the infrastructure around it: SigV4 signing authenticates requests, AWS IAM governs access, and AWS Marketplace handles billing. Two values are required and have no default fallback, the region (`AWS_REGION`) and the Claude workspace ID (`ANTHROPIC_AWS_WORKSPACE_ID`).

**What happened.** An engineer prepared a new container for a Python service. As a test, she ran an `ant` CLI command, saw no error, and marked the environment as ready. A reviewer later noticed that `ANTHROPIC_AWS_WORKSPACE_ID` had never been added to the container.

**Why the test misled us.** The `ant` CLI does not throw when the workspace ID is missing, so the absence of an error said nothing about that variable. Its commands go to Claude Platform on AWS when both variables are set, and `ant beta:worker` is an exception even then.

**Why the service was exposed.** The service builds its client with no arguments, so both values have to come from the environment:

```python
from anthropic import AnthropicAWS

client = AnthropicAWS()
client.messages.create(
    model="claude-opus-5-6",
    max_tokens=1024,
    messages=[{"role": "user", "content": "Hello"}],
)
```

**Corrective steps.**

1. The container definition now sets both variables.
2. The readiness check runs `ant auth status`, which is the way to confirm the CLI's Claude Platform on AWS setup.
3. The image build installs the SDK with its AWS extra, `pip install -U "anthropic[aws]"`, as a documented step.